Full access to earlier reasoning and freedom to route to an older model can conflict in a Claude API application that uses preserved thinking. If the older model cannot read the newer model's thinking blocks, its turns proceed without that reasoning, and a team may decide that this is acceptable. Otherwise the conversation stays pinned to the model that produced the blocks, which prevents the condition called `model_binding_mismatch`.